**Where do sandbox settings actually go?**

Hi all, first week with the Python Agent SDK. I know which sandbox keys I want, but I can't tell how to hand them to `query()`. Is there a class to instantiate?

**Answer:** A plain dict is enough. Pass it as the `sandbox` option of `ClaudeAgentOptions`, then give those options to `query()`. Keep the loop inside a `try` block, because `query()` raises when, for example, `failIfUnavailable` is set and the sandbox can't start.

```python
import asyncio
from claude_agent_sdk import query, ClaudeAgentOptions

sandbox_settings = {
    "enabled": True,
    "autoAllowBashIfSandboxed": True,
    "failIfUnavailable": True,
    "network": {"allowLocalBinding": True},
}

async def main():
    try:
        async for message in query(
            prompt="Build and test my project",
            options=ClaudeAgentOptions(sandbox=sandbox_settings),
        ):
            print(message)
    except Exception as error:
        print(f"Session ended with an error: {error}")

asyncio.run(main())
```